Bashir runs a Model Context Protocol (MCP) server for a university library. It hands out long lists in batches, each with a token for fetching the next one. Two complaints have arrived: a token sometimes leads to a different spot in the list than expected, and a garbled token crashes the whole server process.

Both symptoms match the server guidelines for MCP pagination, where the token is called a cursor and represents a position in the result set. Specification version 2026-07-28 says that servers SHOULD provide stable cursors and SHOULD handle invalid cursors gracefully. Bashir therefore reworks how he generates `nextCursor` values so that they are stable. He also checks the incoming `params.cursor` before using it. When the value is invalid, his server stays up and replies with an error, which SHOULD use code -32602 (Invalid params).